A bike-share operator's maintenance agent can call a function that the developer defined to look up a dock's repair history. His event loop prints the agent's progress, watches for the end of the run, and skips every event type it does not recognize. One of the skipped types is the call to that lookup.

On Claude Managed Agents, a tool that the developer defines is a custom tool, separate from the prebuilt toolset `agent_toolset_20260401` with its `bash`, `read`, `write` and other tools. The agent's custom tool calls appear on the session's event stream as `agent.custom_tool_use` events, where a session is one run of the agent.

Runtime code must handle each of these events. The loop needs its own branch for `agent.custom_tool_use`, and that branch has to run for every occurrence, since the agent may check several docks in one session.